SOLO mode in the Agent Battle workshop (anthropics/cwc-workshops), which uses a local event server plus one quick-tunnel, has two entries in the `/cwc-setup` playbook. `event server failed` is diagnosed from `/tmp/event-local.log` and usually means this step is missing:

```bash
(cd event && npm install)
```

`tunnel failed` occurs only in SOLO mode and is a transient cloudflared issue, fixed by re-running `./setup.sh`. A zero-byte `/tmp/cloudflared` should be deleted so that `tunnel.sh` re-downloads it.